App Attest tokens, which Anthropic issues to devices running an attested iOS or macOS app, are limited in scope, lifetime and permissions. Each one is scoped to the developer's workspace and expires after 1 hour. Its permissions on the Claude API cover two operations only, which are sending messages and counting tokens.